**Code review: a stream handler for Claude's code execution tool**

The handler below takes parsed events from a Messages API request sent with `"stream": true` and the code execution tool, which runs commands in Anthropic's sandbox. It is plain Python working on each event's JSON as a dictionary.

```python
def handle(event, state):
    if event["type"] == "content_block_start":
        state["block_type"] = event["content_block"]["type"]
    elif event["type"] == "content_block_delta":
        if state["block_type"] == "bash_code_execution_tool_result":
            print(event["delta"])
```

**Comment 1: the output is never printed.** The code waits for deltas on the result block, and none are sent. After a pause while the command runs, the whole result is delivered in one `content_block_start`.

**Comment 2: the command is dropped.** Deltas belong to the input. A `server_tool_use` block such as `bash_code_execution` starts first, and its arguments follow as `input_json_delta` fragments in `partial_json`.

```python
def handle(event, state):
    if event["type"] == "content_block_start":
        block = event["content_block"]
        if block["type"] == "server_tool_use":
            state["input"] = ""
        elif block["type"] == "bash_code_execution_tool_result":
            result = block["content"]
            if result["type"] == "bash_code_execution_result":
                print(result["stdout"], result["stderr"], result["return_code"])
    elif event["type"] == "content_block_delta":
        if event["delta"]["type"] == "input_json_delta":
            state["input"] += event["delta"]["partial_json"]
```

**Comment 3: do not require a result in the same response.** When Claude calls one of the application's own client tools alongside code execution, the call comes back with no result attached. The caller must return `tool_result` blocks for the client tools, and the sandbox result appears in a later response.